**Prompt cache lookup range on the Claude API**

Cache lookup on the Claude API scans back only about 20 content blocks from a breakpoint, the marker that ends a cacheable prefix. The range matters for busy agent loops. When a loop appends more than ~20 content blocks between one call and the next, cached content farther back is beyond what the scan covers from that breakpoint. Explicit breakpoints, meaning `cache_control` markers you set yourself (up to four), are useful in that situation.